`allowed_domains` and `blocked_domains` control which domains Claude can reach through the Claude API's server tools that access the web, such as web search and web fetch. Each is a field on the tool object. A request may use one or the other, never both at once. This web search definition uses an allow list:

```json
{
  "type": "web_search_20250305",
  "name": "web_search",
  "allowed_domains": ["example.com", "docs.python.org"]
}
```